Students upload lecture recordings to a study app whose transcription tool is slow, and whose syllabus lookup is fast. Claude requests both in the same reply. The developer knows that results from one reply belong in a single message and wonders how a long-running job fits that rule.

Async tools, an optional Claude Platform feature for slow custom tools, relax the rule in part. Normally with parallel tool use (several `tool_use` blocks in one assistant turn), every `tool_result` block goes back together in the next user message. With async tools, that requirement covers each call's first `tool_result` block. Later blocks of a call that is still running go in later messages.

So the app's next user message holds the syllabus result and the transcription call's first block side by side. Further transcription blocks follow afterward. Splitting the first blocks into separate messages still reduces parallel tool use.